The Origin plugin's listing in the Claude marketplace makes a claim about where its answers come from: "Every answer comes from your real data — never inferred, never stale." This is the listing's own description of the plugin, which it says connects Claude to the user's live endpoint telemetry.